Reviewing logs for a subtitle-editing service, an engineer sees the "checked at" timestamp of the company's Amazon S3 bucket change on the afternoon it was attached to a workspace, apart from any daily rhythm. He wants a list of what moves that value.

For Enterprise Frontier Safeguards (EFS) customer-owned storage, in beta, the Admin API fields `healthy` (whether the latest check passed) and `last_checked_at` (when it ran) are set by three events:

1. The bucket is activated.
2. The bucket passes Anthropic's check before it's attached as `safeguards_storage`.
3. On Claude Platform, the daily check reaches a result.

The second event fits his afternoon change. The third has a condition worth noting in his logs: if a day's check reaches no result, both fields stay as they were, and `healthy` can read `true` for a broken bucket. New objects under `slab/` or `safeguards-data/slab/` during requests are the way to notice a failure.